**The harness-integrity gate ignores intent**

The harness-integrity gate in the `/claude-api hillclimb` loop reacts to an edit of a listed harness file regardless of how the edit came about. A slip made while changing the Claude-powered app counts, and so does a modification proposed by the analyzer, the one subagent the loop uses. In each case the file's contents alter the hash that the eval runner computes, and the next run stops until the user reviews the diff and approves. "Listed" means named in `_state.json.harness_paths`; files left off that list are not covered, apart from the runner and its lockfiles.